With `tool_choice` naming `search_knowledge_base`, the first Claude Messages API call always triggers retrieval for a flow that later returns citable `search_result` blocks. The Python code then loops over `response.content`, because the `tool_use` block may not come first, and reads the query from it. Here `knowledge_base_tool` is the custom tool definition, `messages` holds the user's question and `search_knowledge_base` is the application's own search function.

```python
response = client.messages.create(
    model="claude-opus-5",
    max_tokens=1024,
    tools=[knowledge_base_tool],
    tool_choice={
        "type": "tool",
        "name": "search_knowledge_base",
        "disable_parallel_tool_use": True,
    },
    messages=messages,
)

tool_use = next((block for block in response.content if block.type == "tool_use"), None)
if tool_use is not None:
    tool_result = search_knowledge_base(tool_use.input["query"])
```